**When the context usage indicator appears in Claude Code for VS Code**

From the first reply onward, VS Code users of Claude Code's new look can see the context usage indicator. That timing arrived on January 6, 2027 with version 2.1.361. Anyone who preferred the way it worked earlier can return to it with a value of 50 for the setting named `claudeCode.contextUsageThreshold`.